**`team_chat:write:member` and the channel membership scopes**

`team_chat:write:member`, singular, is the only granular OAuth scope listed for "Join a channel" in Zoom Team Chat, with no admin variant. The plural `team_chat:write:members` is for inviting channel members. `team_chat:read:list_members` lists them, `team_chat:delete:member` covers both removing a member and leaving a channel, and `team_chat:delete:batch_members` covers batch removal; these four have `:admin` variants. The mapping is from the Chat Channels table in the granular scopes reference of the partner-built Zoom plugin for Claude (anthropics/knowledge-work-plugins).